Adding a tool to a Claude-powered app can change more than the quality of its answers. The team may also want to see what each case cost, how long it took, how many tool calls it made, and how many words or tokens it produced. The eval's runner can log all four of those values case by case, next to the output-quality grade. Measurements of this kind are known as side-channel metrics.